**Failing, empty and oversized shell output in a slash command**

When a Claude Code slash command embeds shell commands, each marked by `!` and wrapped in backticks, testing should cover what happens if they fail or return unusual output. Failure can be provoked with the first three lines below; the next two produce empty output, and the last produces a million lines.

```markdown
!`exit 1`
!`false`
!`command-that-does-not-exist`
!`echo ""`
!`cat /dev/null`
!`yes | head -n 1000000`
```

This set of inputs is what the testing guide of the command-development skill, in the plugin-dev plugin of anthropics/claude-plugins-official, recommends for bash edge cases.